The `elicitation` capability is where an MCP client declares which elicitation modes it supports, and in Model Context Protocol version 2026-07-28 it does so in each request. Elicitation lets a server ask the user for input, in form mode (a schema-driven form) or URL mode (a link the user opens). Servers must not use any mode the client hasn't declared. An empty object declares form mode only:

```json
{ "elicitation": {} }
```

Both modes are declared like this:

```json
{ "elicitation": { "form": {}, "url": {} } }
```